The `webhook_error` category in **Recent errors** points to your endpoint or the connection to it, but in Claude Enterprise Inference hooks it doesn't prove that your AI security server is at fault. A network problem on Anthropic's side can surface as `DlpWebhookTransportError` · `webhook_error` too. Failures that happen inside Anthropic's systems have their own label, `DlpWebhookRelayError` · `relay_error`. In those cases your server usually wasn't contacted, and the circuit breaker that stops enforcement doesn't count them.